**MCP Tasks (`io.modelcontextprotocol/tasks`)**

Tasks is an official Model Context Protocol (MCP) extension that provides asynchronous task execution for long-running operations. It is identified as `io.modelcontextprotocol/tasks`. The Tasks extension is opt-in: a client uses it only if both the client and the server declare support in the `extensions` field of their capabilities. The community-maintained Extension Support Matrix has a Tasks column that records which clients support it.